Whether an analysis can go to stakeholders gets one of three answers. If errors, methodological issues or missing analyses turn up, the rating is "Needs revision," and Claude lists the required changes by priority. Work that is largely correct but rests on limitations or assumptions that must be communicated earns "Share with noted caveats," along with a list of those caveats. Sound methodology, verified calculations, noted caveats and nothing blocking earn "Ready to share." This confidence scale is the final step of validate-data, a skill in Anthropic's Data Analyst plugin.